"Another organization", as the Claude API restrictions on `limited` networking cloud sandboxes use the phrase, is any Claude organization other than the one that runs the Claude Managed Agents (beta) session. It includes a second organization owned by the same company. API keys and access tokens from trusted organizations are left out of the category, with one exception: they do count as another organization's when a call triggers a Claude Code routine.